`anthropic.messages.create` is the OpenTelemetry span (a timed record of one operation) that the Anthropic SDK emits for a Messages API call. For a streaming call, this span stays open while the stream is being consumed. It ends at one of two moments: when your code has read the stream all the way through, or when your code closes the stream. Code that stops reading partway therefore has to close the stream, because until it does, the span doesn't end.